**`toolRunner` and `runUntilDone()` in the Anthropic PHP SDK**

`$client->beta->messages->toolRunner(...)` creates the beta tool runner, which executes the tools that Claude calls and manages the conversation. It accepts the named arguments `maxTokens`, `messages`, `model` and `tools`. Calling `$runner->runUntilDone()` returns the final message. The tools in this example are `BetaRunnableTool` objects defined earlier.

```php
$client = new Client();
$runner = $client->beta->messages->toolRunner(
    maxTokens: 1024,
    messages: [['role' => 'user', 'content' => "What's 15 + 27?"]],
    model: Model::CLAUDE_OPUS_5_6,
    tools: [$getWeather, $calculateSum],
);

$finalMessage = $runner->runUntilDone();
```